**Q: theme-factory skill: where are the theme definitions, and is there a preview?**

The definitions are in the `themes/` directory, and the preview is `theme-showcase.pdf`. In Anthropic's theme-factory skill, found in the anthropics/skills repository, each theme has a file in `themes/` with its complete specification: the color palette with hex codes, the font pairings for headers and body text, and the theme's visual identity. The PDF serves a different job. It shows all 10 pre-set themes visually so that a user can look at them before choosing one. Claude is told to display that PDF unmodified and to read the matching file from `themes/` after a theme has been selected.